The Elicit plugin, listed on the Claude marketplace for searching and analyzing scientific papers, gives access to a large body of academic literature. Its marketplace listing puts the size of that corpus, meaning the collection of papers that can be searched, at over 125 million academic papers. The figure is the listing's own claim.